A team can raise its eval score over several rounds, declare victory and ship nothing, if the thing that rose was an artifact of a faulty harness. That outcome is worse than never having iterated on the Claude-powered app. An eval command that runs cleanly gives no protection, since running and measuring correctly are different properties. For this reason the `/claude-api hillclimb` workflow, which improves an app round by round against a fixed eval, requires certain checks on the harness to pass before the first round is spent.